**I assumed Auto re-routes every message. My chat got harder halfway through, so why didn't it move up to Opus 5.5?**

Auto doesn't choose again on each message. The model router in unified Claude (beta, Enterprise plans) picks a model for the conversation as a whole, from Haiku 5.5, Sonnet 5.5, and Opus 5.5, and the chat stays on that pick. The reason is to preserve the prompt cache.

The model can still change if you switch it yourself. When a conversation has grown more demanding than your opening message suggested, select the model you want in the model picker.